**Optional tools** is a field on the **Microsoft 365** card of the Claude for Government Config page. It gives Claude extra tools in the Claude Desktop Microsoft 365 connector through two choices: **SharePoint lists and page publishing** and **Sharing links**. Both choices are off by default, and both need Claude Desktop 19.9903.0 or later. The tools that make changes also require a write permission, which is a Microsoft Graph delegated permission selected under **Access** on the same card.